# Why device policy doesn't reach Claude Code in the cloud

Anika pushed her company's agent rules out through device management, then noticed they had no effect on tasks running remotely. Managed settings, the centrally administered rules for Claude Code, can reach a session in three ways: server-managed settings from the Claude admin console, an MDM or OS-level policy, and a managed settings file.

Only the first of these, server-managed settings, reaches cloud sessions hosted by Anthropic. An MDM profile or a settings file does not apply there. For Anika, the fix is to put the rules she needs in Anthropic-hosted cloud sessions into server-managed settings in the Claude admin console, as Anthropic's enterprise guide to securing coding agents describes.